**Import & export** is the Settings page in Claude Desktop on third-party (3P) where a user exports their data to a zip file in order to move it to a new device. Export and import are both off by default. When the page is absent from Settings, or it's there but shows no **Export…** button, the user should ask their administrator to turn on export and import. In managed configuration, the administrator does this with the `claudeAiImport` setting.